**Q: What goes into a good demo for a slash command I'm distributing through a Claude Code marketplace?**

Three parts, according to the marketplace guide in the plugin-dev plugin's command-development skill: an invocation that the user can try right away, a "What you'll get" list of benefits, and sample output. The guide illustrates this with a made-up `/analyze-code` command and a demo titled "Quick Security Audit". The invocation is:

```
/analyze-code src/ --security
```

The benefits list covers security vulnerability detection, code quality metrics, performance bottleneck identification and actionable recommendations. The sample output groups findings into Critical and Warnings, with entries such as "SQL injection risk in users.js:45", and closes with numbered recommendations, including running `/analyze-code --fix` for auto-fixes.